Developers who want to see an incident response agent for site reliability engineering (SRE) built with Claude Managed Agents can watch Gagan Bhat, from Anthropic's Applied AI team, lead a session on exactly that. The agent is assembled from start to finish, live in the terminal. Anthropic offers the webinar on demand under the title "Cooking with Claude: Building an SRE Incident Response Agent."